**Do the extra reference files bundled with my Agent Skill cost tokens on every request?** *I have several long companion documents next to `SKILL.md` and I'm tempted to delete them to save context.*

They have no immediate cost just for existing. Agent Skill content reaches Claude's context window in three stages:

1. At startup, only the metadata of all Skills is pre-loaded, meaning each Skill's name and description.
2. Claude reads a Skill's `SKILL.md` only when that Skill becomes relevant.
3. Claude reads additional files only as needed.

Your companion documents belong to the third stage, so they take up context only when Claude reads them. Trimming is better aimed at `SKILL.md` itself, because after it loads, every token in it competes with conversation history and other context.